**Decision guide: does an event count as an unanticipated problem?**

Section 8.4 of a protocol produced with Anthropic's clinical-trial-protocol skill (anthropics/life-sciences repository) uses a definition it attributes to OHRP/FDA for an "unanticipated problem involving risks to participants or others." Put these questions to the incident, experience or outcome. It qualifies only if all three answers are yes.

1. Is it unexpected? Its nature, severity or frequency is not described in the protocol, consent form, investigator brochure or device labeling.
2. Is it related, or possibly related, to participation in the research?
3. Does it suggest that the research places participants or others at greater risk of harm than was previously known or recognized?

The skill lists these examples:
- a cluster of similar adverse events that suggests increased risk
- one serious injury that was not anticipated
- a protocol deviation that increases risk to participants
- a breach of confidentiality
- loss of study drug or device
- a participant complaint about research conduct that raises safety concerns
- an error in the informed consent process that affects participant rights or welfare

Two kinds of event are excluded. An individual serious adverse event (SAE) that is expected and consistent with known risks remains simply an SAE. A protocol deviation that does not increase risk or affect participant rights is also not an unanticipated problem.

If the event qualifies, report it to the sponsor within 24 hours and to the institutional review board (IRB) within the period the IRB specifies, typically 5-10 days. The sponsor decides whether FDA reporting is required. Document a description, an analysis against the criteria, actions to prevent recurrence, the impact on the research and participants, and any amendments or corrective actions implemented.